**Q: How can I tell the setup container finished properly on Docker Compose? Also, will it clobber the CA already sitting in `data/`? This is for an MCP tunnel in Claude Enterprise.**

Look at the last line of the log. A successful run ends with:

```
init completed successfully
```

As for the certificate authority (CA), an existing one is safe: when the setup component finds a CA in `data/`, it keeps it. What setup writes to that directory is its CA and the proxy's server certificate. This is why `data/` has to stay in place when you rerun setup, since it can hold a CA that is already on the tunnel.

Run setup from the deployment directory of the first host. On an added host, it can add a second CA to the tunnel and replace that host's certificate.